The loop body is the code you write inside the iteration over a Claude SDK tool runner (beta), the helper that automates tool calls. It executes after the runner yields a Messages API response and before the following request is sent. From there you can read the message and, if you want, alter the runner's state. Once the body returns, the runner looks at whether message history changed. A modified history makes it skip its automatic append of the assistant message and tool results and proceed with your state exactly as you left it.